**How can I tell which thinking blocks got thrown away after an edit on Claude Sonnet 5.6?**

Look at the top-level `input_transformations` array in the Messages API response. It is named `inputTransformations` in Java and PHP, and `InputTransformations` in C# and Go.

Claude Sonnet 5.6 runs a prefix check, confirming that nothing before a returned thinking block has changed. If your request carries the `thinking-binding-controls-2026-08-01` beta header and sets `prefix_mismatch_behavior` to `"drop_block"` under `thinking.block_binding`, the API removes the blocks that fail the check and lists them in that array. Without the setting, the default result is a 400 error. Dropping blocks can raise output tokens, so `"drop_block"` is a temporary measure.